Showing a user the complete string `The answer is (C` takes one step in application code, because the Claude Messages API returns just the continuation. The developer sent `The answer is (` as the last `assistant` message in `messages`, and Claude Opus 4.5 (deprecated on Anthropic-operated platforms) replied with `C` alone.

```python
prefill = "The answer is ("
text = "C"  # the response's text value
full = prefill + text
```

The developer-written part is the prefill, which the response never echoes. Prefills work on Claude 4.5 and earlier models unless retired on the platform, and other models return a 400 error.